How can Claude authenticate to a company's gateway or cloud provider without a stored credential? In Claude Tag, a system connected through Federated agent access receives proof of identity in signed form instead. That proof states which organization is calling and which of its agents made the request. Its format is a JSON Web Token, or JWT, and Claude Tag calls it the identity token. The engineer who configures the verifying side pins values taken from it.